Netomi's digital world model is a structured graph of a brand's products, content, policies, and actions, along with the relationships between them. Puneet Mehta, Founder and CEO of Netomi, names it as the second of three technologies behind Agentic Digital Experience (ADX), the company's product for adapting a whole website to each customer as they browse. Its effect, by his account, is that every page and interaction is understood in the context of the whole brand.